**The advisor `model` attribute in `anthropic_beta_agent`**

`model` appears as an optional string in two advisor blocks of the `anthropic_beta_agent` resource in the Anthropic Terraform provider: `multiagent.coordinator.agents.advisor` and `multiagent.multiagent_20261001.advisor.enabled`. In each place it holds a Claude model id. The same condition covers both, namely that the chosen model must be permitted as an advisor for the model that powers the agent.

```terraform
multiagent = {
  multiagent_20261001 = {
    advisor = { enabled = { model = var.advisor_model } }
  }
}
```